**Getting a Bot Endpoint URL while developing locally**

A Zoom Team Chat chatbot running on a developer's own machine still needs a value for the Bot Endpoint URL setting in the Zoom Marketplace. An HTTPS address with a webhook path fills that role, for example `https://abc123.ngrok.io/webhook`. For local development, the Zoom plugin's build-zoom-team-chat-app skill (in Anthropic's knowledge-work-plugins repository) obtains such an address by exposing the local server on port 4000 with ngrok, using these two commands:

```bash
npm install -g ngrok
ngrok http 4000
```